A developer deciding which Zoom Apps SDK release to install can follow the advice of the partner-built Zoom plugin in anthropics/knowledge-work-plugins: use version 0.16.26 or later, which its zoom-apps-sdk migration guide calls the latest stable. The package to install is `@zoom/appssdk`, and the dependency line that the guide gives for package.json carries a caret in front of the version number:

```json
"@zoom/appssdk": "^0.16.26"
```